**recipe360: what it does and when to use it**

recipe360 is one of the two items included in the Recipe360 plugin in the Claude marketplace. Its description in the plugin's listing says that it runs a person's recipes, which are repeatable data workflows, through Recipe360 "so the result is identical every time, on any model, with proof." The same description names the occasions for using it: when the person asks to run, repeat, review or audit a data workflow.